# Worked example: will this Claude telemetry destination fit the limits?

A telemetry *destination* tells the Claude API which OTLP endpoint gets its OpenTelemetry spans and which headers authenticate the delivery. This call with the Anthropic Python SDK, made with admin credentials, creates one:

```python
import anthropic

client = anthropic.Anthropic()

destination = client.organization.telemetry_destinations.create(
    endpoint_url="https://gateway.example.com/otlp",
    headers={"authorization": "Bearer YOUR_OBSERVABILITY_API_KEY"},
    traces={"content_mode": "metadata_only"},
    workspaces={"type": "all"},
)
```

A team plans a larger version. The organization has 7 enabled and 2 disabled destinations. The new one needs four headers with 4,096-byte values and a selection of 1,200 workspaces.

**Slot.** Disabled destinations count toward the organization's limit of 10, so 9 are used. This destination takes the last slot.

**URL.** An endpoint URL can be 2,048 characters long, and this one is far shorter.

**Headers, one by one.** Four is under the limit of 20 headers. Each name is under 128 bytes, and each value is exactly at the 4,096-byte maximum.

**Headers, together.** Names and values combined may total 16,384 bytes. The values alone come to 4 × 4,096 = 16,384, so the names push the plan over. At least one value has to shrink.

**Workspaces.** A destination allows 1,000 selected workspaces, and 1,200 is too many. `{"type": "all"}` covers every workspace in the organization without a selection.

The team should keep the header values at hand. Changing the host of the **OTLP endpoint URL** in the Console later means entering them again, and any **Traces endpoint URL** must then get the same host or be cleared.